Get Plugin Marketplace is an endpoint of the Plugins API, listed under the beta part of the Claude API. It retrieves one plugin marketplace, chosen by its ID:

```
GET /v1/organizations/plugin_marketplaces/{marketplace_id}
```

The path parameter `marketplace_id` is a string that carries the prefix `marketplace_`, as in `marketplace_01HxQ3v9KpZ2mTn8RwLc4Ys7`. Only Claude Enterprise organizations can use the Plugins API. Claude Platform (Claude Console) organizations and organizations with HIPAA readiness enabled cannot call this endpoint.